Every morning, the technical writers at a hardware company open Claude and switch models before typing anything, because the company-wide starting model isn't the one they prefer. Their team lead asks whether the writers could simply start on the right one.

On a Claude Enterprise plan, the Default model setting on a custom role does this. An admin opens Organization settings > Roles, chooses the writers' role, selects the Models tab and, under Default model, picks the model that new conversations start on for that role. Only models the role has access to can be selected, so if the preferred model isn't selectable, the admin first turns it on under Model access on the same tab. The setting is optional. A new role whose Models tab is left unconfigured starts on the organization default model.